Where should cost-versus-intelligence tuning begin for a Claude API workload? The answer depends on whether a newer version of the model exists. An application on Claude Opus 5, for instance, would try Claude Opus 5.5 before anything else; in Anthropic's coding tests, most upgrades cost less per solved task. With no newer version to try, the opening move is to compare effort levels on the model already in use, known as an effort sweep.